When a complaint gets bumped up at a furniture retailer, a senior representative opens the ticket, looks up past orders, searches the help articles, writes a reply and sometimes calls in the repairs team. Her manager wonders how much of that chain software could carry.

Anthropic's guide "Building Effective AI Agents" uses almost this case as an illustration. An AI agent is a language model system that works independently, using tools connected to a company's real systems. According to the guide, an agent handling customer support escalations could read the issue, check account history, consult knowledge bases, draft personalized responses, and loop in specialists, all without human intervention. The guide presents this as an example of what an agent could do, to show how agents differ from rigid prewritten scripts. Its five steps line up with the representative's routine.